**Why the computer use toggle does nothing yet on a Mac**

On a Mac, turning on **Enable computer use** in Claude Desktop has no effect until macOS lets Claude both act and see. Clicking, typing, and scrolling come from the Accessibility permission. Viewing the screen's contents comes from the Screen Recording permission. To grant whichever is outstanding, use the **Open System Settings** button shown next to it and allow access there. The feature needs macOS 14 or later, and this permissions step is specific to macOS, since setup on Windows ends with the toggle.